The accessibility-review skill, part of Anthropic's Design plugin in the knowledge-work-plugins repository, sets out a testing approach in five steps. First comes an automated scan, which the skill says catches about 30% of issues. Next are keyboard-only navigation, then screen reader testing with VoiceOver and NVDA, then color contrast verification. The last step is zooming to 200% to see whether the layout breaks.